**Why a vector search result must lead back to readable text**

A developer who runs a similarity search wants to read the matching passages and use them when generating a response. Bare vectors cannot serve either purpose, since people cannot interpret a list of numbers directly. Retrieval-augmented generation (RAG) systems therefore keep the human-readable content reachable from each stored embedding, the numerical vector that represents a text chunk. Claude Academy's course "Claude with Google Cloud's Vertex AI" calls storing both the embedding and its original text crucial for this reason.